An application with many separate Messages API calls does not need every one of them rewritten to change where Claude inference runs. Developers can add `inference_geo` request by request, or make the choice once for the whole workspace, for example:

```
default_inference_geo: "us"
```

That second route is the workspace's default inference geo, part of data residency on Claude Platform and usable with the models that support the feature. It is closed on Claude Models on Google Cloud (Anthropic managed), where workspace inference geo settings cannot be configured.